**A PowerShell guard hook after installing Git for Windows**

Installing Git for Windows can weaken a PowerShell guard hook in Claude Code. If the hook never set `onFailure`, it no longer blocks on failure once Claude Code locates Git Bash. Two fields in the hook's configuration prevent this. For a timeout or failure to block the call both with and without Git Bash, add `"onFailure": "block"`, supported from v2.1.295. For the hook to stay in PowerShell instead of moving to Git Bash, add `"shell": "powershell"`.